Amara bakes bread before dawn and, with dough on her hands, prefers asking Claude for Android to "set a 40-minute timer for the sourdough." One morning no timer is created, and a 4:30 AM alarm request fails as well.

Claude for Android sets alarms through the phone's Clock app and uses the device's standard alarm and timer functions, on all Claude plans. When alarms or timers aren't being created, two things on the device deserve a look. Amara should ensure that her device's Clock app is enabled and up to date. She should also check that her "Do Not Disturb" settings aren't preventing alarms. When she retries, it helps to specify AM or PM and any recurring days for an alarm, and to say what a timer is for so that it can be labeled.